# A conversation about a customer who left the ZDR eligibility list

*A product manager and an engineer work at a company that offers zero data retention (ZDR) on Claude Platform to its customers, known as end customers.*

**Manager:** One of our ZDR customers is missing from the latest copy of Anthropic's eligibility list. Do we cut them off?

**Engineer:** Not for that reason. They were eligible when we first served them with ZDR, so they stay eligible after coming off the list. That changes only if Anthropic tells us otherwise.

**Manager:** What about the mark, the `efs_edc_20261119` entry we set in `policy_attestations` on their user profile? It names an older list version.

**Engineer:** It stands. Anthropic creates a version each time it adds or removes companies, and it can retire old ones. Neither event alters marks we've already made, so there's nothing to resend.

**Manager:** So the rule is the same for every model?

**Engineer:** Claude Opus 5.6 has a dated rule. For that model, the customer must be eligible when we first serve them with ZDR on or after February 1, 2027. An earlier match doesn't replace being eligible at that point.

**Manager:** Suppose we decide to end their ZDR anyway. We delete the mark?

**Engineer:** We end it by no longer sending their requests with ZDR. The mark is a separate decision. If they also have Enterprise Frontier Safeguards through us, it stays on the profile. If they don't, we can remove it once the ZDR requests have stopped.